**Q: Am I right that in LaunchNotes' Graph, Claude runs the data pipelines and doesn't just write a summary at the end?**

That matches how LaunchNotes CEO Tyler Davis described it. In Anthropic's case study he said: "Graph functions as an ETL platform with Claude managing the data pipelines." ETL stands for extract, transform, load. Davis illustrated it with a request for sprint analysis: when an engineering manager asks for one, Graph creates a pipeline that pulls data from Linear and GitHub, processes it, and delivers meaningful results. Graph is LaunchNotes' developer productivity product, and it uses Claude in Amazon Bedrock to turn engineering data into insights managers can act on.